**Q: We ticked every prerequisite for Security posture in the Compliance API. Is a successful response guaranteed now?**

Not quite. First confirm the list. Three conditions must hold for Security posture data to appear in the Compliance API:

- The organization is on Claude Enterprise.
- Security posture is available to that organization.
- Its parent organization has the Compliance API enabled.

You also need a Compliance Access Key with the matching scope: `read:compliance_activities` or `read:org_audit` for the Activity Feed, and `read:compliance_org_data` or `read:org_audit` for the results endpoint.

Even so, the Security posture results endpoint returns 404 for some organizations when all three conditions hold and the page has not been turned off. Code that loops over organizations should handle a 404.